**Q: Can I run a few Claude model and effort combos first, then decide afterward what score counts as good enough?**

For a staircase walk, the quality floor has to be registered before the search begins, because the floor defines the region that the walk traces.

Lay out model tiers as rows, ordered by capability, and effort notches as columns from low to high. The cells that clear the floor form an upper-right region, and the cheapest acceptable configuration sits near that region's lower-left boundary. The walk enters at the top-left cell, the strongest in-grid tier at low effort, and moves monotonically along that boundary, measuring each visited cell on your eval.